The `anthropic_rbac_group` resource in the Anthropic Terraform provider supports import of an existing RBAC (role-based access control) Group. The `terraform import` command takes the resource address followed by the group's ID, for example:

```shell
terraform import anthropic_rbac_group.example_rbac_group '<rbac_group_id>'
```

In this command, `<rbac_group_id>` is a placeholder for the actual ID of the group being imported.